**Q: Our organization is on a HIPAA-ready Enterprise plan. I've been telling colleagues that this stops Anthropic from holding on to Security posture attestations. Am I right?**

No. An attestation is a person's recorded statement, made on the Security posture page in claude.ai Organization settings, of how your organization stands on a recommended security control. Anthropic stores the latest attestation for each control, plus any comment that was saved with it.

A HIPAA-ready Enterprise plan doesn't change that. The same goes for two other arrangements: organizations that use customer-managed encryption keys and organizations with zero data retention for Claude Code also have their attestations stored by Anthropic.